**Q: I'm about to embed Zoom meetings in a React Native app. Is there a recommended order for calling things, from launch to exit?**

The Zoom plugin for Claude, a partner-built plugin in the anthropics/knowledge-work-plugins GitHub repository, lays out a recommended runtime flow for React Native apps that use the Zoom Meeting SDK. It has six stages. The app bootstraps and wraps its tree with `ZoomSDKProvider`. Next, `initSDK` runs a single time. The app then checks `isInitialized()` ahead of any meeting action. After that, the user picks either `joinMeeting` as a participant or `startMeeting` as a host. The native Meeting SDK UI and session run from there. Finally, the app calls `cleanup()` when it shuts down or the user logs out.